**Briefing: how evals run on Claude Managed Agents, according to the launch-your-agent skill**

The launch-your-agent skill, in the repository anthropics/launch-your-agent, holds that Claude Managed Agents needs no separate eval product. Its approach relies on features that each session, meaning each run of the agent, already has.

*The per-run check.* In the skill's default build, a run is kicked off with the `user.define_outcome` event, carrying a text rubric and `max_iterations: 3`. The Outcome grader scores every session against that rubric. Its verdict, such as `satisfied` or `needs_revision`, is recorded together with an explanation in the session's `outcome_evaluations[]`. The deliverables themselves land in `/mnt/session/outputs/` and are retrieved with the Files API.

*The multi-case check.* A golden set is a group of real past cases with known-good results. One pass over it consists of N sessions, one for each test case, all on the same agent version. Pinning the agent `version` is what makes the results comparable. Session `usage` supplies the cost of each case alongside its quality.

*The check after changes.* Following any agent update (v2, v3…), the skill re-runs the golden set on the new version and diffs the verdicts. This is meant to catch the situation it describes as "fixed one case, broke another". When the agent runs on a scheduled deployment, the same re-run acts as the pre-flight check before the deployed version is changed.

*Where the rubric sits.* The skill places the rubric in the kickoff and keeps it out of the system prompt. Updates to an agent create a new version, but a rubric edit touches only the kickoff, so sharpening the criteria later is free and requires no version bump.